**Our agent handles lots of different jobs, and I've been pasting instructions for all of them into the system prompt. It's getting long. Is there a better approach?**

Anthropic's April 2026 agent harness article argues that pre-loading prompts with task-specific instructions does not scale across many tasks. Every token added depletes Claude's attention budget, and it is wasteful to pre-load context with rarely used instructions.

The article's answer is to give Claude access to skills. Each skill has YAML frontmatter, a short description that is pre-loaded into the context window and gives an overview of the skill's contents. The full skill can be progressively disclosed: Claude calls a read file tool to load it if a task calls for it.